The `build-agent` skill in Anthropic's Small Business plugin sets one rule that the business owner's wishes cannot override. When Claude writes a new reusable skill, it must not build anything that sends or spends without approval gates, the checkpoints at which the skill stops for the owner's permission. The wording is "Do not build something that sends or spends without approval gates. Ever, regardless of what the owner asks for." An owner's request to leave those gates out is not treated as an exception.